**The leading thinking block is optional**

The leading thinking block of a Claude API response holds Claude's reasoning and, whenever it exists, is positioned ahead of the text and tool-call blocks. Under adaptive thinking (`"type": "adaptive"`) it is not guaranteed. In a tool loop such as Anthropic's inventory agent on `claude-opus-5-6`, the model can leave it out if the next step is obvious. Response-handling code should therefore check the type of each block and work correctly when no thinking block turns up.